Test users are the people allowed to link their organizations to a Linked billing app before it is live. Linked billing is in beta on the Claude API as part of Claude Platform OAuth. Two limits apply to them. An app's **Test users** list holds up to 10 people, and every app keeps a separate list. Anyone who links while the app isn't live must also set a monthly spend cap, which can be $50 USD or lower.